A user reports that text gets cut off in Gabriel's weather app on an iPhone SE. When Claude ran the app for him earlier, it came up on a different simulated phone, where everything fit.

The iOS Simulator pane in Claude Code Desktop (public beta on macOS) displays whichever device the app actually launched in. To get a particular one, Gabriel names it in his request:

```text
run it on the iPhone SE simulator
```

Claude then targets that device when it builds and launches the app, and the pane streams the iPhone SE screen next to the conversation. The devices here are simulated iPhones and iPads provided by Xcode, not physical hardware, so Gabriel can look at the clipped text on his Mac.